**Q: Our nightly batch should finish in about 20 minutes. I don't want a stuck Managed Agents workflow run hanging around all day. What cap makes sense, and where does it go?**

Ask for it in the agent's system prompt. A dynamic workflow run in Claude Managed Agents (beta) has a 24-hour lifetime by default, and the agent, which writes the workflow from its prompt, can set a shorter one:

```text
Give the run a one-hour time limit.
```

Choose a limit a few times longer than the work should take, and keep it under 24 hours. One hour fits a 20-minute job, since it is three times the expected duration. A job expected to take two hours would get something like six.